**What does a successful call to the connector requesters endpoint give back?**

A 200 response from List Connector Request Requesters in the Claude API (`GET /v1/organizations/connector_requests/{directory_connector_id}/requesters`) is a JSON object with two top-level fields. `data` is an array of requester entries, one per request, newest first. `next_page` is a pagination token, typed as a string or null. Your parser therefore reads the entries from `data`, since the body itself is an object.

The endpoint belongs to the Connectors API, which is in beta for Claude Enterprise organizations only. Claude Platform (Claude Console) organizations and organizations with HIPAA readiness enabled cannot use it. Send `anthropic-beta: ce-connectors-2026-09-16` on every request, because a request without that header returns `404`.